**Self-test: five questions on self-hosted Claude Managed Agents**

The subject is self-hosted Claude Managed Agents, in which you host the server (`cma-server`), its database and the sandboxes where an agent's tools run. Answer each question before reading on.

**1. An agent's shell command prints a file's contents in your sandbox. Can that output leave your network?**
Yes. The output is a tool result, and tool results are part of the conversation. For each model call, the server sends the conversation so far, including tool inputs and tool results, to your inference provider.

**2. Nobody has chosen a different inference provider. Where do model calls go, and what accompanies the conversation?**
They go to the Claude API, which is the default. A call to the Claude API carries three IDs as well: the session's, its agent's and its environment's.

**3. Does the admin CLI use a different key from the `ant` CLI?**
No. The admin CLI (`cma-server-admin`), which creates environments and their environment keys, holds the server API key, and so does `ant`. Your applications use that same credential for their requests to your server.

**4. You have the archives of two releases. Which operator guide describes the version that you installed?**
The one from that release's archive. Every release's archive includes its own `operator-guide.md`, written for that version.

**5. Which agreement licenses the server software?**
The "Software License Agreement: Claude Managed Agents Server", published at https://www.anthropic.com/legal/self-hosted-managed-agents-license.